**What does an `allowedChannelPlugins` entry look like? Just plugin names?**

A name alone isn't the format. In this Claude Code managed setting, which determines the plugins that can register as channels (research preview), each entry is an object giving the plugin and the marketplace it comes from:

```json
{
  "channelsEnabled": true,
  "allowedChannelPlugins": [
    { "marketplace": "claude-plugins-official", "plugin": "telegram" },
    { "marketplace": "acme-corp-plugins", "plugin": "internal-alerts" }
  ]
}
```

The first entry approves the official Telegram plugin, and the second approves a plugin from an example internal marketplace. `channelsEnabled` appears alongside it because the list requires that setting to be `true`. Team, Enterprise, and Console admins can set the list, and it replaces the Anthropic-maintained allowlist.